Halfway through a hands-on workshop, a backend developer gets stuck on an exercise and wants to see what a working version looks like. He is working on Deal Desk, the Claude Managed Agents workshop app in Anthropic's anthropics/cwc-workshops repository, and the finished reference he needs is the `solution/` directory.

The two directories hold the same Next.js app. In `starter/`, the one participants build during the workshop, the API route handlers are stubbed with TODOs. In `solution/`, every route handler in `app/api/` is fully implemented. Because the apps otherwise match, he can open the handler he is stuck on under `solution/app/api/` and read a completed version of the file he is filling in. The solution's README points to the root README for setup and to the starter README for the exercise walkthrough.